`"compaction": {"type": "summarize"}` marks a Claude API request as an on-demand compaction request, a beta capability that also needs the `compact-2026-09-04` header. A request marked this way stands apart from the conversation's turns. It carries the conversation in its current state, and the API summarizes all of the messages it contains, once.

```json
"compaction": {"type": "summarize"}
```